Images influence Claude prompt caching at the messages level only. Adding or removing one anywhere in the prompt invalidates cached message blocks, and the tools and system caches stay valid. A change to the `tool_choice` parameter has the identical footprint. Of the three cache levels, `tools`, `system` and `messages`, just the last is affected by either change.